**The executive-briefing skill: purpose, triggers and shape**

Anthropic's GitHub repository anthropics/claude-agent-sdk-demos includes a multi-agent research system in its `research-agent` folder. Among that demo's files is a skill named `executive-briefing`, a set of written instructions stored at `research-agent/.claude/skills/executive-briefing/SKILL.md`. Its job is to take research findings and turn them into briefings ready for executives. The file opens with this metadata:

```
---
name: executive-briefing
description: "Transforms research findings into executive-ready briefings. Automatically activated when user mentions 'executive', 'briefing', 'C-suite', 'board', 'leadership', or 'presentation'."
---
```

The body of the file adds its own list of activation triggers, the phrases that bring the skill into play when a conversation mentions them. There are nine: "executive summary", "executive briefing", "C-suite", "board presentation", "leadership team", "stakeholder update", "management report", "one-pager" and "key takeaways".

Briefings written under the skill rest on one organizing idea, the BLUF principle, short for Bottom Line Up Front. The writer begins with the conclusion and leads with what matters, and the skill gives a plain reason: executives are busy.

That principle shows in the one-page template the skill prescribes. A header names the topic, the date and the audience the briefing was prepared for. Five sections follow in a fixed order: Bottom Line, Key Findings, Implications, Recommended Actions, and Risks & Considerations. Bottom Line is the first thing under the header, so the conclusion reaches the reader before the supporting findings do. A footer closes the page with a brief list of sources and the person to contact with questions.